Ask one question about each piece of code that calls Claude on a customer's bill: do you fully control it? An agent working in a sandbox for a single customer is outside your full control, so it should hold that customer's OAuth access token from Claude Platform Linked billing (beta). If the answer is yes everywhere, because all customer-billed requests come from your own back end, per-customer credentials are unnecessary and you bill customers as your operator service account.